`IZoomVideoSDKRecordingHelper` is the helper that starts cloud recording in the Zoom Video SDK for Linux. It is obtained from the SDK object with `sdk->getRecordingHelper()`. Its `canStartRecording()` method serves as the permission check, and `startCloudRecording()` should be called only after that check returns `ZoomVideoSDKErrors_Success`. The Zoom plugin's guide writes the sequence as three steps:

```cpp
// 1. Get recording helper
IZoomVideoSDKRecordingHelper* rec = sdk->getRecordingHelper();

// 2. Check permissions
if (rec->canStartRecording() == ZoomVideoSDKErrors_Success) {
    // 3. Start recording
    rec->startCloudRecording();
}
```